**I switch between a Windows laptop and a Mac. Is computer use the same in the Desktop app and the Claude Code CLI?**

Both let Claude control apps on your screen, but they differ in platform and setup.

* **Platforms**: the Desktop app supports macOS and Windows. The CLI is macOS only and requires macOS 14 or later.
* **Turning it on**: Desktop uses a toggle in Settings. In the CLI, run `/mcp` in an interactive session and enable `computer-use`.
* **Auto-unhide**: this brings back apps that were hidden while Claude had full control of the screen. Desktop makes it an optional toggle, whereas the CLI always has it on.

On your Windows laptop, use the Desktop app. On the Mac, either one works.